**Q: Has anyone at Anthropic set up a comparison between one expensive model doing all the research and a strong model handing the reading off to cheaper ones?**

The Claude Managed Agents notebook `CMA_plan_big_execute_small.ipynb`, in anthropics/claude-cookbooks, examines the economics of that orchestrator pattern. A frontier orchestrator delegates the token-heavy web reading to cheap parallel workers. The setup is measured against a solo-frontier control that is matched for rigor.

Costs are metered per thread with `usage.list_cost`. A session `budget` serves as the guardrail on the fan-out to workers. A Managed Agents budget amount is in cents, so "500" is $5.